**Sessions won't start after a laptop lid closed too early**

A paralegal shut his laptop partway through setup, and sessions in the Claude tab of Claude Desktop on third-party (3P) now fail with **Couldn't download Claude Code**. He wants to know what starts the download again.

The missing piece is the Claude CLI binary, the agent helper through which the app runs chats, tasks, and Code sessions. When its download was only interrupted, one more attempt is enough, and there are three ways to trigger it:

* Start a new conversation or task.
* Restart the app, which tries the download again unless `isClaudeCodeForDesktopEnabled` is `false`. That value turns Code off.
* Click **Import** in the claude.ai import wizard, in Claude Desktop 4.23118.0 or later.

If his firm has turned Code off with that key, a restart won't try the download, so he should start a new conversation or task.